Anthropic pre-built Agent Skills are folders of instructions, scripts and resources that Anthropic manages and that Claude uses through the Messages API, such as `xlsx` and `pptx`. Their versions are written in date format, for example `20251013`. Anthropic releases new versions as it makes updates to these Skills. A request that specifies an exact version in the Skill's `version` field gets stability, because it keeps naming the same release after newer ones appear.